**Troubleshooting: files, resources and cleanup in Claude Managed Agents (Ruby SDK)**

**I can't work out how to list the files that belong to one session.**
Call the files API with two arguments: the session's ID in `scope_id`, and the `managed-agents-2026-04-01` beta in `betas`.

```ruby
files = client.beta.files.list(scope_id: "sesn_abc123", betas: ["managed-agents-2026-04-01"])
```

**I have a file listing but nothing on disk.**
Saving a file is a separate step. Download by file ID, call `read` on what comes back, and write it in binary mode.

```ruby
content = client.beta.files.download(files.data[0].id)
File.binwrite("output.txt", content.read)
```

**My loop over session resources assumes every entry has an ID.**
Resources are the items attached to a session, returned in `.data` by `client.beta.sessions.resources.list`. Memory store entries carry no `id`, so filter them out before reading that field.

```ruby
listed = client.beta.sessions.resources.list(session.id)
listed.data.each { |entry| puts "#{entry.id} #{entry.type}" unless entry.type == :memory_store }
```

**I can't delete an environment.**
`client.beta.environments.delete(environment.id)` works only if no session references the environment. When sessions still depend on it, `client.beta.environments.archive(environment.id)` turns it read-only and lets those sessions carry on.

**I want to see what a session did without holding a stream open.**
Poll the event list. `auto_paging_each` moves from page to page for you.

```ruby
client.beta.sessions.events.list(session.id).auto_paging_each do |event|
  puts "#{event.type}: #{event.id}"
end
```